**Q: Matter types in litigation-legal intake?**

The intake in the `matter-workspace` skill, part of the litigation-legal plugin in Anthropic's claude-for-legal repository, names seven categories for litigation work: contract dispute, employment, IP, regulatory / investigation, product liability, class action and other. You are asked for a type while creating a matter with `/litigation-legal:matter-workspace new <slug>`. The skill also instructs Claude to read the plugin's practice profile, the practice-level CLAUDE.md, for typical categories. A wage claim by a former employee would fit employment, a patent suit would fit IP, and anything that matches none of the six named types goes under other.